**Code review: reporting success after generating a deck with Claude's PowerPoint skill**

The Python code under review adapts the Claude Cookbook's financial Skills notebook (Anthropic SDK 2.0.0 or later, model configured as `claude-sonnet-5-5`) to make an executive presentation:

```python
ppt_response, ppt_results = create_skills_message(
    client,
    executive_ppt_prompt,
    [{"type": "anthropic", "skill_id": "pptx", "version": "latest"}],
    prefix="executive_summary_",
)
print("Executive presentation created successfully!")
```

**What is right.** The skills list is correct for slides: `"skill_id": "pptx"` with type `anthropic` and version `latest` selects Anthropic's PowerPoint skill. Unpacking two values also matches the helper. `create_skills_message` belongs to the notebook and ends with these lines, where `download_all_files` comes from the notebook's `file_utils` module:

```python
results = download_all_files(client, response, output_dir=str(OUTPUT_DIR), prefix=prefix)
return response, results
```

So `ppt_response` is the API response, `ppt_results` describes the downloads, and `"executive_summary_"` reaches the download step as its prefix.

**What needs changing.** The success message prints no matter what `ppt_results` contains, so an empty list or a failed download would still be announced as a finished presentation. For its executive deck, the notebook prints a download summary and then tests two things, that at least one result exists and that the first one succeeded:

```python
print_download_summary(ppt_results)
if len(ppt_results) > 0 and ppt_results[0]["success"]:
    print("Executive presentation created successfully!")
```

`print_download_summary` is imported from `file_utils` as well. The length test has to come first in the condition, since indexing `[0]` on an empty list would raise an error.